**Queue the user's next message until the stream closes**

A chat user hits Enter again while Claude's streamed reply is still printing. In an app built on message threads (Claude API beta, header `message-threads-2026-08-12`), the new message should wait in a local queue. The server can't continue from a response it is still generating, so an early `"thread": {"type": "continue"}` request risks a 404 with the code `thread_not_found`. The app already has the needed `id` from `message_start`; its signal to release the queued turn is the `message_stop` event.